**Q: Legal examples on the Claude product page: what's shown?**

A: Anthropic's Claude product overview page includes three illustrative legal tasks, each labeled "Opus High." For case law research, Claude pulls the cases, verifies all three citations against CourtListener, and drafts a memo in Microsoft Word with the precedent first. For deposition preparation, it reads 187 documents tagged to a witness in Everlaw, builds a chronology first, and lays out 19 questions across five topics in Microsoft Excel; the prompt asks for one row per question with the supporting document cited. For contract review, it checks the returned Northfield MSA against Legal/Playbook.docx, redlines four clauses, and flags two that the playbook doesn't cover.